Threads stop first, the totals come next, and the session's own status arrives last: that is the order in which a Claude Managed Agents stream reports a pause at the budget cap. Each pausing thread is announced by `session.thread_status_idle` carrying `stop_reason: budget_reached`, although a thread that finishes its turn on the cap-crossing request carries `end_turn`. The totals for usage and list cost follow in `session.usage`. The sequence closes with `session.status_idle`, whose `stop_reason` is `budget_reached`.